**Why did Claude forget something I told it two hours ago?**

*Long Claude Code session. Early on I said not to touch the `legacy` folder. Now it's acting like I never mentioned it.*

Compaction is a likely cause. When a conversation nears the auto-compact window, Claude Code automatically summarizes it, and instructions that existed only in the conversation may not make it through. Two things do survive: the project-root CLAUDE.md, which holds persistent instructions you write, and auto memory, the notes Claude keeps from your corrections and preferences. To make your `legacy` folder rule last, add it to the CLAUDE.md at your project root.